Two engineers at a real-estate listings site received extra Claude allowance while search was down. One had a personal ceiling beforehand, and the other had only ever used the team's standard one. The developer wonders whether a single undo step suits both.

It doesn't, because the rollback in the Spend Limits API for Claude Enterprise organizations depends on the earlier state. The first engineer had a per-user override (her own cap), so the limit recorded before the raise is restored with `POST /v1/organizations/spend_limits`. The second had none, so his new override is removed with `DELETE /v1/organizations/spend_limits/{spend_limit_id}`. He then inherits his group, seat-tier or organization default, or becomes unlimited if none exists. Both calls need an Enterprise Admin API key with `write:spend_limits`.

If either joined an incident-responders group, the same rollback removes them with `DELETE /v1/organizations/rbac_groups/{rbac_group_id}/members/{user_id}`.